Code that assumes every key failure notice is followed by a recovery notice, and every recovery preceded by a failure, can misbehave with Claude Platform organization webhooks (beta). Each of the two events about customer-managed encryption keys may fail to arrive. A handler should therefore tolerate two consecutive `external_key.failed` deliveries, as well as an `external_key.recovered` that has no failure event before it.